Mei owns an online shop that sells climbing gear. Her sales reports look odd, and she can't tell whether the cause is purchase tracking, low-quality visits or a setting somewhere. Before trying an auditing tool, she wants to know how much ground it covers.

The listing for GA4 Audit by Markifact, a Claude marketplace plugin for auditing Google Analytics 4 (GA4), names the areas. Its 58 checks on a GA4 property cover:

- settings
- retention
- attribution
- data streams
- traffic quality
- events
- key events
- ecommerce
- integrations
- personal data in URLs

Each of Mei's suspicions matches an item on this list: ecommerce for purchases, traffic quality for visits, and settings for configuration. According to Markifact's listing, every check receives a score of Pass, Evaluate or Fail.